**Overnight jobs stall on approvals and nobody notices until morning.** We run long Claude Managed Agents sessions. Can our server be pinged when one needs a human?

It can, through webhooks. A Claude Managed Agents (beta) application that subscribes to webhooks receives a notification when a session pauses for input, which offers an alternative to receiving events from the session's event stream.

You still have to answer the waiting call. For each tool call whose `evaluated_permission` is `"ask"` (waiting for approval), send a `user.tool_confirmation` event with the call's event ID in `tool_use_id` and `result` set to `"allow"` or `"deny"`. One caution applies to sessions with async tools: the agent may keep working while a call waits, so answer those calls when their tool-use events arrive.